Vendor Legal Questions is one response category of the legal-response skill in Anthropic's Legal Productivity Plugin. It has five sub-categories: contract status inquiry responses, amendment request responses, compliance certification requests, audit request responses and insurance certificate requests. The skill says a template in this category should reference the applicable agreement, give a specific response to the vendor's question, state any required caveats or limitations, and set out next steps and a timeline.